**My report counts the items in `data` from a Claude API list call and treats that as the total. A reviewer flagged it. What's wrong?**

The reviewer has a point. List endpoints on the Claude API are paginated, so the `data` array contains one page of results, which may be only part of the collection. Your count is the size of that page.

On endpoints that paginate with `page` cursors, the `limit` query parameter caps how many items a page can hold. It is a per-page maximum and says nothing about how many items exist overall. To get a true total there, keep requesting pages by sending each `next_page` value back as `page`, and add up the items until `next_page` comes back `null`.